**For our on-call runbook: if a secret stored in a Claude Tag Bundle has to be swapped quickly, is "call the update endpoint" always a valid step for credentials we added over the API?**

Not always, so give the runbook a second branch. In the Claude Tag API (beta, Claude Enterprise only), replacing a secret with `POST /credentials/{credential_id}` under the Bundle's URL succeeds only while the credential's `read_only` field is `false`. Having created it through the API doesn't guarantee that: a later change in claude.ai can turn it read-only.

Once that happens, the update fails with `400` and the code `credential_read_only`, and the API can't rotate the secret. Have the runbook fetch the credential first and look at `read_only`. If it's `true`, a person needs to change the credential in claude.ai.